**Anatomy of a paused Resumable Messages response**

A paused response from Resumable Messages (Claude API, beta) splits its information across fields. `content` lists the blocks that finished and nothing else. `stop_details.resumption` carries the resumption token, the value that lets a later request continue the turn. Here are those fields from a response that completed a `thinking` block and then hit `max_tokens` inside a `text` block:

```json
{
  "content": [{ "type": "thinking", "thinking": "", "signature": "EqQBCgIYAhIM..." }],
  "stop_reason": "max_tokens",
  "stop_details": {
    "type": "max_tokens",
    "resumption": { "type": "available", "token": "Er0BCkYIBxgC..." }
  }
}
```

The cut-off text block is absent from `content`.